**The Paddle Plugin for Claude: An Overview**

Paddle appears as a plugin on the Claude marketplace, at claude.com/marketplace/plugins/paddle. Its listing summarizes the purpose in one sentence: "Read your Paddle account data and take actions across pricing, billing, and integration workflows." That description has two parts. Claude can look at the data held in a user's Paddle account, and it can also act in three areas of work, namely pricing, billing and integration.

The plugin is built on the Paddle MCP server. MCP stands for Model Context Protocol, and an MCP server offers tools, which are named functions that an AI agent can call. Paddle's server is remote and hosted, and an agent reaches it by connecting over HTTPS. The capabilities in the listing are described as things the agent can do after that connection is made.

Four tools are named for the server:

- `execute`
- `report_missing_tool`
- `search`
- `show_metrics_chart`

Pricing work shows what "taking action" covers. According to the listing, a connected agent can build a pricing model and evolve it, and that work includes regional pricing and migrations. The listing also says that the agent can onboard enterprise customers, with custom pricing and manual invoicing as the two elements it names. The first capability concerns the pricing model as a whole, while the second concerns the terms and invoices of particular enterprise customers.